**Predicting what a command will print before running it**

Two questions settle what the Claude API's `ant` CLI shows when no format is requested. First, does the command create or modify something? Then it prints indented JSON, the `auto` format. Second, if it lists or retrieves, where is the output headed? A terminal gets the interactive explorer (a fold-and-search view of the response), and a pipe gets indented JSON. To take the choice away from those defaults, pass `--format`:

```bash
ant models list --format yaml
```